**Q: My manager wants evidence that our Claude skill is better than just prompting without it. How would I show that?**

Run what Anthropic's Complete Guide to Building Skills for Claude calls a performance comparison. Its goal is to prove the skill improves results versus a baseline without the skill, using the metrics from the guide's Define Success Criteria step. The guide's illustration of what a comparison might look like tracks four things. Without the skill, the user provides instructions each time, and the work takes 15 back-and-forth messages, 3 failed API calls requiring retry, and 12,000 tokens. With the skill, the workflow executes automatically, with only 2 clarifying questions, 0 failed API calls, and 6,000 tokens consumed. Those figures are an example of the format.